Can a company on Claude Platform step in and reply to a Safety Case for a customer who keeps Enterprise Frontier Safeguards data in their own bucket? It can't. The company is the party that the customer tells when seven days won't be enough, and that message has to arrive before the response period closes. The reply itself comes from the customer as a response file, placed in the customer's own folders if the bucket is on Google Cloud Storage.